**We stream Claude's output in .NET, and I'd like raw access to the HTTP response too. Once I call `CreateStreaming` through `WithRawResponse`, how do I iterate over what arrives?**

Call `Enumerate()` on the raw response. In the Anthropic C# SDK, the `WithRawResponse` prefix gives you the headers, status code and raw body, and `Enumerate()` deserializes a streaming raw response to an `IAsyncEnumerable` that you consume with `await foreach`. Assuming `client` is an `AnthropicClient` and `parameters` holds your message request:

```csharp
using System;

var response = await client.WithRawResponse.Messages.CreateStreaming(parameters);
await foreach (var item in response.Enumerate())
{
    Console.WriteLine(item);
}
```

The counterpart for a non-streaming raw response is `Deserialize()`, which yields a single C# object such as a `Message`.